**Publishing option: "Open"**

"Open" is the Publishing option in a Claude Team or Enterprise organization that publishes user-submitted skills and plugins to the organization library without review. Everyone can install them, and users can't choose a different offering. Two exceptions apply on Enterprise plans. With Skill and plugin security scanning on, a new item isn't listed for others until it passes the scan, which usually takes a few minutes. Users whose custom role doesn't allow publishing to the whole organization still go through review.